The time and reason of a participant's departure from a Zoom meeting appear as `leave_time` and `leave_reason` in the sample given by the Zoom plugin's WebSockets event reference. They sit in a `participant` object inside `payload.object`, next to the participant's `id` and `user_name`. The Zoom WebSocket event triggered by a participant leaving is called `meeting.participant_left`.

```json
"participant": {
  "id": "participant123",
  "user_name": "John Doe",
  "leave_time": "2024-01-25T10:45:00Z",
  "leave_reason": "left the meeting"
}
```